On a wall screen in a logistics company's operations room, Marek wants a live view of which Zoom calls are running and who is joining them. He also prefers not to host a public URL for Zoom to call.

Zoom WebSockets fit both wishes, according to the event-subscription guide in the Zoom plugin for Claude (a partner-built plugin in anthropics/knowledge-work-plugins). The guide lists them as low latency and best for real-time dashboards with no exposed endpoint. The trade-off is medium setup complexity, one step above webhooks.

For low-latency monitoring the guide chains the skills `zoom-rest-api` → `zoom-websockets`. Marek first gets the meeting through the REST API, then filters the WebSocket events. Filtering is needed because WebSockets have account-level scope: the subscription covers all meetings in the account, not just the ones shown on his screen.